**A benchmark's rates are dated, so check the current ones**

Anthropic's triage measurement of August 19, 2026 priced Claude Sonnet 5 at its list prices, with cache writes at $2.50 USD and cache reads at $0.20 USD per million tokens. Those figures applied to that model in that run and should not be carried over to another model. A developer budgeting for Claude Haiku 5.5, Claude Opus 5.5 or any other Claude model finds the current per-token numbers on the Pricing page of the Claude Platform documentation.